A security team that intends to apply for a Cyber Verification Program access level has a reason to contact its Anthropic account team first. Some of those levels can be ruled out by a separate step: linking the company's internal organization, where staff use Claude, for the Enterprise Frontier Safeguards (EFS) beta. The conversation belongs before the link, which is irreversible.